**Deciding centrally who may use the developer option**

Kwame looks after computers at a retail chain's head office. He has been asking buyers and accountants by email to leave Claude Desktop's developer option alone, while the integration team needs it. He wants a setting instead of a request.

Claude Desktop v2.37337.1 (2026-10-13) added a managed configuration key for this: `developerModeEnabled`, a boolean described as "Allow Developer Mode". For MDM deployment through a plist or the Windows registry, the key name is `developerModeEnabled`. For a local file or bootstrap remote configuration, it belongs in the `workspace` group:

```json
{
  "workspace": {
    "developerModeEnabled": "<boolean>"
  }
}
```

Kwame fills the placeholder with false in the office staff's configuration and with true in the integration team's. The key first shipped in v2.37337.1, so he checks that devices run that release or a later one.